A wrapper around Claude may stream output to its caller while keeping `model`, `usage` and `stop_reason` to itself. If that wrapper is what an eval invokes, the script running the test cases cannot log those fields, and the report loses both cost and truncation information. The remedy to propose is modest in scope: surface the missing fields through a small additive change to the wrapper's final event.